Claude Haiku 5.5's prompt caching minimum is 512 tokens. A prompt sent to `claude-haiku-5-5` with fewer tokens than that is below the minimum cacheable length. Counts taken on Claude Haiku 4.5 should be rechecked against the threshold, because Claude Haiku 5.5 uses the newer tokenizer shared with Claude 4.7 and later models, and the same text comes out as approximately 30 percent more tokens.